Retyping a number, rounding it from memory and paraphrasing it are three things that skills in the Claude for Manufacturing plugin are told never to do. Whatever figure reaches the user, whether a count, a total, a ratio, a percentage or an "N of M" statement, has to come from code executed over the data during the same session, and it has to be printed from that code's result. Anthropic's claude-plugins-official repository holds this requirement as the central rule of the plugin's file `computed-figures.md`.